Rosa is the group accountant for a company with a US entity and an EMEA entity. Every month-end she lines up two intercompany subledgers side by side, hunts for balances that disagree, and types correcting entries into a spreadsheet late into the evening.

Claude Cowork fits this job. It can handle intercompany reconciliation at close: it matches balances across the two entities' subledgers, sorts the differences into categories such as timing, rounding and true breaks, and drafts journal entries that carry a memo and a support reference. Claude Academy lists it as a Finance use case taking about 10 minutes. Rosa places both exports, the FX rate sheet and her journal entry template in one folder, points Cowork at it, and asks for the reconciliation. The matched workbook and the draft entries are written to that same folder for her review.